**Dashboards, workflows and agents on company data, under IT governance**

A company that wants to build dashboards, automate workflows and run agents on its own data, while IT governs that work, will find a partner product described in those terms on the Claude Marketplace on claude.com. The entry carries the heading "Enterprise App Building | Powered by Claude", and the product it presents is called Major. The description of these capabilities is the listing's own.